A volunteer who maintains an animal shelter's software wants to hand Claude a photo of the play yard and ask how many dogs are in it. Picture and question can travel in a single user message. Following the Claude Cookbook vision best-practices notebook (May 8, 2024), the message's `content` list holds the image block first and a text block after it, and the Anthropic Python SDK sends it with `client.messages.create`:

```python
from anthropic import Anthropic

client = Anthropic()
MODEL_NAME = "claude-opus-5-5"

message_list = [
    {
        "role": "user",
        "content": [
            {
                "type": "image",
                "source": {
                    "type": "base64",
                    "media_type": "image/jpeg",
                    "data": base64_string,
                },
            },
            {"type": "text", "text": "How many dogs are in this picture?"},
        ],
    }
]
response = client.messages.create(model=MODEL_NAME, max_tokens=2048, messages=message_list)
```

Here `base64_string` is the photo's bytes encoded as base64 text. A bare counting question like this one produced a miscount in the notebook, so the volunteer should check the answers.